An operations analyst spends an afternoon making a dashboard with Claude, then learns that a colleague in finance made nearly the same one a month earlier. The colleague had sent it only to her own team.

Anthropic described this pattern when it announced the Explore page on December 9, 2026. Something made with Claude at work tends to stay with its maker and the people it was shared with directly. As a result, someone on another team may end up making the same thing.

The company Explore page, available on Team and Enterprise plans, addresses this. It lists shared artifacts, which are things made by describing them to Claude. Next time, the analyst can look on Explore first and build on the original. The page shows him only artifacts he can already open, and a creator shares work there by making sure "Show on Explore" is on.